**The prefix check and a date in the system prompt**

The prefix check compares the `system`, `tools`, and earlier messages before each thinking block returned to a Claude Platform model with preserved thinking, which makes today's date in the system prompt a pitfall. At midnight the date changes, the thinking already in the conversation becomes invalid, and the next request can fail. An append-only app avoids this by keeping the system prompt as it was and stating the new date in a message at the end.